Status 529 keeps appearing for a bike-courier dispatch service that requests schema-shaped JSON through Claude Models on Google Cloud (Google managed). Its runbook says 529 always means the provider is busy, but the spike started the day each courier firm got its own schema.

For structured outputs, a 529 returned before Claude runs can have two meanings on this platform. It may be an `overloaded_error` while the API is busy compiling schemas, and the answer is to retry later. It may also mean the organization has used up its share of compile time. Elsewhere that case is a 429 `rate_limit_error` with the code `schema_compilation_rate_limit_exceeded`, but Amazon Bedrock and Claude Models on Google Cloud (Google managed) return a 529 for it.

The runbook should list both causes. For the used-up share, the options are retrying later or sending fewer different schemas.